Medi-Cal, California's Medicaid program, has provider manuals covering 26 communities, according to the state Medicaid policy checklist in the fraud-detection skill of Anthropic's anthropics/healthcare repository. Each section is a separate PDF at a path of the form `/file/manual?fn=<slug>.pdf`. The checklist notes that the command-line tool curl receives 403 (forbidden) errors from the site, and that pharmacy is carved out to Medi-Cal Rx.